**Our biggest thinking budgets were on the hardest jobs. My plan is to script it: large budget becomes high effort, small budget becomes a lower level. Sound reasonable?**

Skip that script. When a Claude API request moves from extended thinking to adaptive thinking, the former `budget_tokens` number should not be mapped onto an effort level. Instead, find the level recommended for the model you're calling, for example Claude Opus 4.6, under Recommended effort levels in the Effort guide, and use it as the starting value of `output_config.effort`, the setting that governs thinking depth in adaptive mode.

From there, let measurements decide. Run your own evaluations at different levels and compare the results, so that each job's final setting reflects tested performance instead of an old token count.